`artifactsDesignSystemPlugins`, the Claude Desktop on 3P (third-party mode) key that lists plugins Claude may use as design systems, offers a plugin only when its marketplace is added to Plugin marketplaces and pinned there. A Git marketplace needs a full commit SHA as its `ref`. A `url` marketplace needs `manifestSha256` and the archive's `sha256` in its `marketplace.json`, unless the gateway's or bootstrap server's origin serves the marketplace. A plugin kept in another repository is never offered.